**Q: Just checking my understanding: in Claude Code's agent view, if I type `/effort` with nothing after it, I get a menu to choose from?**

Yes, as of Claude Code 2.1.299. In agent view, a bare `/model`, `/effort` or `/fast`, meaning the command typed with no argument, opens a picker. That same release is the one that added `/effort` and `/fast` to agent view. Used there, the two commands set what new sessions start with, so you choose the effort or fast setting in agent view and sessions created afterward begin with it.